Anthropic's article "Building an AI-native revenue organization," dated September 15, 2026, reports that revenue leaders raise the same AI challenges in their conversations with the company. It names three of them. Half the team barely touches the AI it already has. The best sellers build skills and prompts that no one else uses. Leadership has no visibility into usage and spend.